**Demo thresholds that make clearing and compaction both fire**

To show tool-result clearing (dropping old tool output) and compaction (summarizing the conversation) activating within a single run, the Claude Cookbook of March 20, 2026 tuned its Python settings deliberately. Treat the numbers below as an illustration of the shape: a production configuration depends on how your own agent's context grows. With the betas `context-management-2025-06-27` and `compact-2026-01-12` enabled, both edits go into the Claude API's `context_management` parameter:

```python
context_management={"edits": [
    {"type": "clear_tool_uses_20250919",
     "trigger": {"type": "input_tokens", "value": 200_000},
     "keep": {"type": "tool_uses", "value": 6},
     "clear_at_least": {"type": "input_tokens", "value": 30_000},
     "exclude_tools": ["memory"]},
    {"type": "compact_20260112",
     "trigger": {"type": "input_tokens", "value": 180_000}},
]}
```